Before writing any application code, Bea, a newly hired systems administrator at a museum on Claude Enterprise, wants a one-line terminal test that proves she can retrieve the stored files of a specific plugin release.

A curl call to the Download Plugin Version Archive endpoint of Anthropic's Plugins API does that:

```bash
curl https://api.anthropic.com/v1/organizations/plugins/$PLUGIN_ID/versions/$VERSION/content \
    -H 'anthropic-version: 2026-10-21' \
    -H "Authorization: Bearer $ANTHROPIC_API_KEY"
```

She sets `PLUGIN_ID` to an ID prefixed `plugin_` and `VERSION` to one prefixed `pluginver_`, since `latest` is not accepted. `ANTHROPIC_API_KEY` holds an Admin API key with `read:plugins` or `read:org_audit`, or a Compliance Access Key with `read:compliance_org_data` while the Compliance API is enabled. The response body is the `.zip` archive, which she saves under a name built from the two IDs. Organizations with HIPAA readiness enabled cannot use this API.